**Where to look up the cost of Voyage embeddings**

Anyone working out what it costs to embed text with Voyage AI's models should check the pricing page on Voyage's own website, at docs.voyageai.com/pricing. That direction comes from Anthropic's Claude Cookbooks, whose Voyage AI embeddings guide covers setup, available models and a retrieval example but states no price figures of its own, deferring to the Voyage page for them.